For a chat panel in a React app built on the Zoom Video SDK for Web, the Zoom plugin in anthropics/knowledge-work-plugins (a partner-built Claude plugin) provides a worked TypeScript example. A parent passes the SDK client in through a single `client` prop of type `typeof VideoClient`, and the chat client is derived from it.

```typescript
const chatClient = client.getChatClient();
```

Both SDK imports, `VideoClient` and `ChatPrivilege`, come from the `@zoom/videosdk` package. The example lives in `skills/video-sdk/web/examples/chat.md`, where the component is declared as `export const Chat: React.FC<ChatProps>`.